# Decision guide: what goes into a thread restarted from a compaction summary

When threshold compaction (beta, header `compact-2026-01-12`) stops a Claude message thread (header `message-threads-2026-08-12`), it returns a `compaction` block containing a summary, and the conversation moves to a new thread. This flow runs on the Claude API, Claude Platform on AWS, and Claude in Microsoft Foundry. If the block's `content` is not `null`, these choices shape the next request.

| Item | Include it? |
|---|---|
| `"thread": {"type": "create"}` | Yes |
| `system`, `tools` and the same beta headers | Yes |
| `{"type": "compact_20260112", "pause_after_compaction": true}` | Yes |
| The `compaction` block, alone in the first `assistant` message | Yes |
| Other blocks from the compaction response | No |
| Messages placed before the block | No |
| New messages from the triggering request | Not needed |

**Do the last tool results have to be resent?** They do not. The summary accounts for the whole conversation, down to the newest messages in the request that hit the trigger, `tool_result` blocks among them.

**Is the summary alone enough?** If it is, send just the `assistant` message with the block. If recent turns should survive word for word, add them after that message and make the final message a `user` message. On models with preserved thinking, strip `thinking` and `redacted_thinking` blocks from those turns first.

**Is an async tool call still running?** Settle this question before restarting. Results that arrive later from a call still in progress cannot be accepted by a new thread that was started from the summary.